AWS Web Search, a Claude marketplace plugin, runs its searches through an AgentCore Gateway located in the user's own AWS account. The plugin uses Web Search on Amazon Bedrock AgentCore, and its listing states that queries "are served inside AWS rather than sent to a third-party search engine."